A product analyst keeps rewording a prompt for Claude on Amazon Bedrock and judges each version by reading a handful of answers. She can't tell whether her edits help.

Two consecutive modules of Claude Academy's "Claude with Amazon Bedrock" course address this. "Prompt evaluations" comes first and is about measuring a prompt. It covers a typical eval (evaluation) workflow, generating test datasets, running the eval, and two kinds of grading: model-based and code-based.

"Prompt engineering" follows and is about writing the prompt itself. Its lessons cover being clear and direct, being specific, structuring with XML tags and providing examples.

Taken in course order, the modules show her how to test prompts before they turn to techniques for improving them. Each module ends with its own quiz.